**Could I debug my agent's logic by reading its progress updates? I figure they're a trimmed copy of how Claude reasoned.**

They aren't reasoning, so they won't show you how a decision was worked out. On Claude Platform, a progress update is a short note that a supported model, such as `claude-sonnet-5-6`, writes between tool calls for the person who is watching the agent. It covers two things: what Claude found, and what it does next.

The mix-up is understandable, because an update comes back in a thinking block. With the Messages API's beta setting `thinking.display: "updates"` (beta `thinking-display-updates-2026-08-18`), the updates get text while the reasoning blocks stay empty. When you want the reasoning on screen too, show a summary of the thinking.